**Resumable Messages refusal handling: platform availability**

Refusal handling with Resumable Messages lets another model take over a turn that Claude refused. It is offered in beta on every platform in this list:

- Claude API
- Amazon Bedrock (not in AWS GovCloud)
- Amazon Bedrock (bedrock-runtime), through InvokeModel only and not Converse (not in AWS GovCloud)
- Claude Platform on AWS
- Claude Models on Google Cloud (Anthropic managed)
- Claude Models on Google Cloud (Google managed)
- Microsoft Foundry

The beta header is `resumption-2026-10-08`.